Style rules in a prompt get close adherence from Claude Fable 5.2, and that can work against the writing. A hard limit on sentence length is the example to watch for: the model follows it closely, and its prose can turn choppy as a result. The effect appears without any code change. When you move a prompt designed for an earlier model to Claude Fable 5.2, review its style instructions for rigid limits of this kind.